Each night a job asks an agent to tidy a recipe site's data files, and each morning it is found stuck, waiting for a go-ahead that nobody was awake to give. The developer wants the script to say yes to everything.

Claude Managed Agents (beta) signals such a pause with `session.status_idle` and a `stop_reason.type` of `requires_action`. The waiting calls are listed in `stop_reason.event_ids`. This Python loop confirms each one and stops at `end_turn`:

```python
with client.beta.sessions.events.stream(session.id) as stream:
    for event in stream:
        if event.type == "session.status_idle" and (stop_reason := event.stop_reason):
            match stop_reason.type:
                case "requires_action":
                    for event_id in stop_reason.event_ids:
                        client.beta.sessions.events.send(
                            session.id,
                            events=[
                                {
                                    "type": "user.tool_confirmation",
                                    "tool_use_id": event_id,
                                    "result": "allow",
                                },
                            ],
                        )
                case "end_turn":
                    break
```

Two conditions apply: use it only when the session has no custom tools and doesn't run in a self-hosted sandbox.